A developer at a ticket-resale marketplace is building a staging copy of a production agent. The plan is a short script that reads the Slack token out of the production credential store and saves it into a second one.

The script cannot work, because credentials in Claude Managed Agents vaults are write-only. A vault is the store that holds the credentials an agent's sessions use. A secret goes in through the SDK method `vaults.credentials.create()`, and it cannot be read back out afterwards.

For staging, the developer has two routes. One is to use the existing vault. The other is to make a new vault with `vaults.create()` and call `vaults.credentials.create()` with a token obtained from wherever the team originally got it. A vault should not be counted on as the team's retrievable copy of a secret.